The task-management skill of Anthropic's productivity plugin spells out how Claude should answer "what's on my plate" or "my tasks". Claude is to read `TASKS.md`, the shared task file, and then summarize two of its four parts: Active and Waiting On. As a last step, the skill tells Claude to highlight anything that is overdue or urgent.